**Q: Old and new versions of my Agent Skill both pass every assertion, yet I suspect one is nicer. How do I compare them without favoring the new one?**

Try a blind comparison. Present both outputs to an LLM judge without revealing which version of the skill produced which. The judge scores holistic qualities (organization, formatting, usability and polish) on its own rubric, and since it doesn't know the origins, it is free from bias about which version "should" be better.

Blind comparison complements assertion grading, where each verifiable statement about the output is marked PASS or FAIL. Your case is the one it is meant for: two outputs can both pass all assertions and still differ significantly in overall quality.